**`url` in an MCP elicitation request (Managed Agents on Amazon Bedrock, beta)**

`url` is the link an MCP server asks a person to open, inside a `request` of `type: "url"` on `agent.mcp_elicitation`. It is an `https` address no longer than 8,192 bytes on the host `bedrock-agentcore.{region}.amazonaws.com`, where `{region}` is the AWS Region in the gateway's `gateway_arn`. It has no port, user name or password. Only the session's creator can read it; any other caller receives null, so the application must read the event while signed in as that person.